`ant beta:environments create` with the config `type: self_hosted` creates the Claude Managed Agents environment whose sandboxes run on your own Kubernetes cluster. It is the first step of installing the `cma-sandboxes` Helm chart:

```sh
ant beta:environments create --config 'type: self_hosted'
```

The environment also needs an environment key, which the Console issues. The key and the environment's id later go into a Kubernetes Secret that the dispatcher mounts.